**What's the "Claude is using this device" label above my simulator, and should I do anything about it?**

That badge appears above the device screen in Claude Code Desktop's iOS Simulator pane while Claude is driving the simulated device. Hold off tapping until it clears. You and Claude control the same device, so a tap from you changes the app state Claude sees, and waiting means that the result reflects the app rather than your input. Once the badge clears, you can tap and swipe again. The pane is in public beta in Claude Code Desktop on macOS.